Whose credentials does Claude use when it works in a Voluum account, and which system does it reach? The credentials are the user's own, supplied through a Voluum OAuth login, and the requests go to the live Voluum API. The Claude marketplace listing for the Voluum plugin puts it this way: "Uses your own Voluum OAuth login and acts on your behalf against the live Voluum API." Voluum is a performance-marketing tracking and analytics platform.